**Settings that invalidate the prompt cache**

The Claude API's prompt cache, which saves later calls from reprocessing a repeated prompt prefix, depends on more than the text of the messages. Changing the tools, the thinking configuration, the effort level, or the model from one request to the next invalidates some or all of what was cached. Calls that are meant to share a cache should therefore use one model and hold its settings fixed.